**Serving different display contexts with MCP icons**

Interfaces differ in resolution and in the context where an image appears. A Model Context Protocol (MCP) server can cover those cases by offering several variants, and each client should then pick the one that best fits what its user interface needs. Under revision 2026-07-28 of the specification, the variants are listed together as `Icon` objects in the `icons` array.